Three parts of a hand-built Amazon S3 setup for Enterprise Frontier Safeguards (beta) customer-owned storage need your own comparison against the CloudFormation template from the Claude Console. They are the S3 Inventory configurations, the KMS key's policy and settings (rotation, for example), and everything in the bucket policy apart from the two statements that refuse other setups' roles. The Console's check does confirm that Anthropic can use the key through Amazon S3, but these three areas fall outside what **Test setup** examines.